# Starting Enterprise Frontier Safeguards setup on AWS and Google Cloud

A company that wants to offer Enterprise Frontier Safeguards (EFS) to its customers through Claude Platform on AWS or Claude Models on Google Cloud (Anthropic managed) begins with two steps. If the company is an approved company, no access request for EFS comes before them.

**1. Accept the terms.** This step needs an admin.

- Open the Grants or Programs page in the Claude Console, at platform.claude.com/settings/grants.
- Click **Open Verification Portal**.
- Follow the instructions for accepting the terms on your platform. Claude Platform on AWS has one set of instructions, and Claude Models on Google Cloud (Anthropic managed) has another, so pick the one that matches where your organization runs.

**2. Contact your Anthropic account team.** The rest of the setup steps come from the account team, so ask for them once the terms are accepted.

There is a checkpoint between the second step and the work that follows it. The account team has to confirm that your organization can offer EFS to your customers, and you begin the remaining steps only once that confirmation arrives. Accepting the terms in the Verification Portal isn't the signal to proceed.

The order on both platforms is therefore: an admin accepts the terms, you ask the account team for the remaining steps, the team confirms, and you carry out those steps.